Two percent of the context window is the size of the skill character budget that Claude Code adopted in release 2.1.32. Because the budget grows with the window, a larger context window lets more skill descriptions appear untruncated. Another skills change shipped in that release of Anthropic's agentic coding tool: automatic loading of skills kept under `.claude/skills/` in any additional directory passed with `--add-dir`.